When an AI agent retries a write operation, the concern is being charged twice. Attaching an Idempotency-Key is how the write tools of the official Porkbun MCP server address this. The server's Claude marketplace listing claims that retries never double-charge and presents the key as part of a design meant for autonomous use.